The explainability score rates the quality and relevance of the explanations Claude gives for its support ticket routing decisions. Human raters can produce it by scoring explanations on a scale, with 1–5 as an example. The goal is an average score of 4 or higher. It belongs to the standard success criteria used when a large language model handles ticket routing.